**Worked Example: Two Developers, One C++ Codebase**

Suppose two developers share a codebase and both want to use Claude Code on it. One works on Fedora and the other on Windows. They are considering clangd-lsp, the plugin found at `plugins/clangd-lsp` in Anthropic's `anthropics/claude-plugins-official` repository on GitHub. It brings clangd, a language server for C and C++, to Claude Code, and what it offers is diagnostics, formatting and code intelligence.

Their first check is whether the plugin recognizes their files. The project uses `.cxx` for implementation files, `.hpp` for headers, and a few older files ending in `.C`. The supported list reads `.c`, `.h`, `.cpp`, `.cc`, `.cxx`, `.hpp`, `.hxx`, `.C` and `.H`, so all three of their extensions are covered.

Next, each developer installs clangd by following the plugin's README. The Fedora developer runs:

```bash
sudo dnf install clang-tools-extra
```

Had that developer been on another Linux distribution, the command would differ. The README gives `sudo apt install clangd` for Ubuntu or Debian and `sudo pacman -S clang` for Arch Linux.

The Windows developer has two routes to pick from. One is a download from the LLVM releases page, github.com/llvm/llvm-project/releases. The other is a single command:

```bash
winget install LLVM.LLVM
```

Either route follows the README's Windows instructions, and this developer chooses winget.